**Briefing: the SEO Skills plugin**

SEO Skills is a plugin in the Claude plugin marketplace on claude.com. Surendran B made it, and its listing carries the label "Anthropic verified." The plugin provides 9 skills for AI agents in the area of SEO (search engine optimization) and Search Console.

The marketplace listing describes the plugin in one line: "9 SEO & Search Console skills for AI agents: settled-window comparisons, striking-distance wins, CTR bleed audits, branded splits, cannibalization, 301 migrations, and H1 alignment."

That description names seven areas of work:

1. Settled-window comparisons
2. Striking-distance wins
3. CTR bleed audits
4. Branded splits
5. Cannibalization
6. 301 migrations
7. H1 alignment

Three of these names use standard web shorthand. CTR stands for click-through rate, 301 is the HTTP status code for a permanent redirect, and H1 is the top-level heading element in HTML.

The number of skills and the number of named areas differ: the plugin has nine skills, while the description lists seven topics. The one-line description does not say which skill handles which topic, so the seven names are best read as a summary of coverage, not as a roster of the nine skills.

Authorship and verification are also separate details. The listing credits the plugin with the words "Made by Surendran B," and "Anthropic verified" is the mark shown alongside its description.